**An address allowlist that holds only the older address type**

Priya maintains a list of network addresses from which her design agency's traffic is accepted. Years ago she entered the office's IPv4 ranges and never touched the list again. Before colleagues update Claude Desktop, she wants to know whether those entries are still enough.

They may not be. Claude Desktop v19.28495.1 (2026-12-15) changed how sessions connect: they now try IPv6 and IPv4 addresses in turn, usually IPv6 first. The method is known as Happy Eyeballs and is defined in RFC 8305. Because a session can use either address family, an organization that uses an IP allowlist needs to add both its IPv4 ranges and its IPv6 ranges. Priya keeps her existing IPv4 entries and adds the agency's IPv6 ranges next to them.